The D&B Risk Analytics plugin for Claude rests, according to Dun & Bradstreet's listing, on two elements: verified risk data and policy-driven logic. The data is anchored in the D‑U‑N‑S® Number, which Dun & Bradstreet calls the global standard business identifier. The company says the two together provide the foundation for consistent decisioning across systems of record and for scalable risk operations in regulated environments.